# Worked example: one repository, several branches, and Claude Code sessions

Marco is halfway through a Claude Code conversation about a search feature when a bug report arrives for the release branch. He has three ways to handle branches and conversations, and each changes something different.

**Switching branches in place.** Claude sees the files of whichever git branch is current. If Marco checks out the release branch, Claude now sees that branch's files, yet the conversation history does not change. Everything they discussed about the search feature is still in the conversation.

**Using a git worktree.** Each Claude Code conversation is a session tied to the current directory. Git worktrees create a separate directory for an individual branch, so Marco can give the release branch its own directory and start a second session there. The search session and the bug-fix session then run in parallel.

**Forking the conversation.** Later he wants to try a second design for search while keeping the first discussion intact. He types:

```text
/branch
```

Despite the name, this command branches the session. It copies the history into a new session ID and leaves the original session unchanged, and the `--fork-session` flag does the same. Resuming would instead have continued the original session.

The next morning Marco opens the `/resume` picker from the search directory and does not see the bug-fix session. The picker shows sessions from the current worktree by default. Its keyboard shortcuts widen the list to other worktrees or projects, which brings the missing session into view.